`stop_reason` decides how an application handles a pending call to the Claude API's advisor tool (beta), meaning a consultation that the executor model requested from the advisor model and that has no result yet. With `"pause_turn"`, append the assistant message unchanged and send the request again with the same advisor tool and the same `advisor-tool-2026-03-01` beta header. With `"tool_use"`, the executor also called one of your own client tools in that turn. Send the `tool_result` blocks as usual, and the advisor call runs at the start of that next request.